Session Notes is a plugin on the Claude marketplace for users of Claude Code. It adds a private notepad, and each Claude Code session gets its own. The notepad is opened with the `/notes` command. Its marketplace listing describes it as "A private notepad for each Claude Code session (/notes)", and the page is at claude.com/marketplace/plugins/session-notes.